Stating what a spreadsheet should do and getting back a workbook with working formulas, several linked-in-purpose sheets, and styled headers, colors and borders is the generation workflow that Anthropic demonstrates with the Claude Agent SDK. Claude takes the user's requirements and produces the spreadsheet, with calculations, automatic recalculation and formatting among the supported features. The desktop app that shows this is the Excel Demo, an Electron sample for local development that should stay out of production and large-scale use.